**Q: Can we skip the baseline work and go straight to buying good anomaly detection for our agents?**

No. Anthropic's Zero Trust for AI agents guide says anomaly detection depends directly on established behavioral baselines, meaning a record of how each agent normally acts. Without a clear picture of normal behavior, detection has no reference point for deciding what qualifies as abnormal. Baseline quality also shapes detection quality: the stronger the baselines, the more effectively detection can distinguish genuine threats from routine variation. In the guide, baselines range from manual definitions at the Foundation tier to continuous refinement with drift detection at the Advanced tier.